**My Claude eval feels too easy. Can I make it tougher by phrasing the questions more cryptically?**

Cryptic phrasing may make cases look hard, but it changes what you measure. Difficulty in an eval case should come from the problem, not from the prompt's wording. When hard-looking cases are merely worded obscurely, the score measures prompt-deciphering, that is, how well the model works out what you meant. State the problem plainly and let the problem itself be hard. The same check applies when reviewing an existing set: read the cases that seem difficult and decide whether the challenge lies in the task or only in understanding the question.